# Choosing answers in "Create Plugin Settings"

"Create Plugin Settings" is an example slash command (create-settings-command.md) in the plugin-settings skill of plugin-dev, a toolkit in Anthropic's claude-plugins-official GitHub repository. It helps a user create `.claude/my-plugin.local.md`, with `my-plugin` as a placeholder plugin name, by asking two single-choice questions.

**Should the plugin run here?** The first question is "Enable plugin for this project?" Answering Yes sets `enabled` to true in the file, and answering No sets it to false.

**How much validation?** The second question is "Validation mode?", and its answer lands in `validation_mode`:

| Choice | What the option promises | Value written |
|---|---|---|
| Strict | Maximum validation and security checks | `strict` |
| Standard | Balanced validation (recommended) | `standard` |
| Lenient | Minimal validation only | `lenient` |

Standard is the one option the example marks as recommended.

**What is not asked.** The YAML frontmatter of the template has two more fields that no question covers, and the template gives them set values:

```yaml
max_file_size: 1000000
notify_on_errors: true
```

Under the frontmatter, a markdown body states which validation mode is configured and says: "To modify settings, edit this file and restart Claude Code."

**Changing a choice later.** Once the file exists, the command has Claude give the user its location, summarize the configuration and explain manual editing. Claude also reminds the user that changes take effect after a restart of Claude Code, and notes that the file is gitignored, so it won't be committed.